**Running Claude on the server where the code lives**

Kwame's build tools and test data sit on a rented virtual machine, and he has been syncing files down to his laptop just so Claude can see them.

With an **SSH** environment in the Code tab of Claude Desktop (Claude Code inside the desktop app), the syncing is unnecessary. An environment determines where Claude executes, and SSH puts it on a remote machine you connect to over SSH, such as your own server, a cloud VM, or a dev container. Kwame can save one by selecting **New environment**, choosing **SSH**, and picking a connection and a folder on the remote machine.

A running task can keep going while Desktop is disconnected, which helps when his Wi-Fi drops. One limit applies: with a Claude account, the task can stop when its sign-in expires, so he shouldn't assume a disconnected task will always run to completion.